Milk appearing in an on-screen shopping list, after you approve a prompt for **Add item**, is the sign that Claude found and called the tool registered in an MCP App's view. Getting there takes two messages in Claude on the web: the first opens the app and names the connector, and the second asks for milk. Beforehand, add your server as a custom connector, begin a new conversation in the unified Claude experience (chat and Cowork combined), and choose **Manual** as the permission setting in the message box. This procedure is the test for an app tool, a feature that isn't available in every organization or conversation.